Two members of a climbing club disagree about their new website. Devon wants to describe the site in a few sentences and have it made for him. Priya already coded a version over the holidays and only needs somewhere to put it online under the club's own address.

The Wix connector in the Claude marketplace covers both starting points, according to its listing. For Devon, the listing says a user can create a professional website from a prompt. For Priya, it says a user can bring a site built with code, or with another AI tool, and publish it with hosting, which the listing calls "reliable", and the user's own domain. Whichever route the club picks, the first step is the "Add to Claude" option on the Wix listing on claude.com.